**Q: How does the month-end-prep skill decide that two Zoho Books documents might be duplicates?**

Step 4 of the skill, in Anthropic's Small Business plugin, uses the same rule as for Xero: a document keyed twice is two documents. Invoices and expenses are scanned separately against four criteria:

- the same `customer_name` for invoices, or `vendor_name` for expenses
- the same `total`, within 0.01 in the base currency
- dates within 5 calendar days of each other
- both unpaid, or one paid inside the window

The usual false positives are recurring expenses, which have `recurring_expense_id` set, and invoices created from a recurring invoice, which have `recurring_invoice_id` set. Claude is told to show that id so the owner can see why.